The scope of `eager_input_streaming` is a single tool. The field sits on an individual Claude API tool definition and turns off input buffering for that tool alone. A streamed request that defines several user-defined tools should therefore repeat it on each one, provided the client can handle invalid JSON. The definitions below are shortened, with `description` and `input_schema` omitted.

```json
{"name": "search_database", "eager_input_streaming": true}
```

```json
{"name": "send_email", "eager_input_streaming": true}
```